**Q: Can I tell from telemetry which permission mode Claude Code was in for a given tool call? I assume anything a subagent does is invisible there.**

You can, and subagent calls are covered. Claude Code's `tool_decision` OpenTelemetry event has a `permission_mode` attribute showing which permission mode each tool call was checked in, including calls that subagents make.

Query `permission_mode` together with `session.id`, the per-session identifier, to see the mode for each call within a session. The same event also carries `decision`, `source`, and `tool_name`, so one query can show the tool, the mode it was checked in, whether it was allowed or denied, and where the decision came from.